The `/vendor-ai-review` skill (ai-governance-legal plugin, anthropics/claude-for-legal repository) names human review as a common point of conflict between a company's AI policy and a vendor's terms. The policy requires a person to review outputs for certain use cases, but the vendor's terms state that AI outputs are final. For this conflict the skill places the fix inside the company: "Workflow needs to impose the human step, not the vendor terms."